**`store.postgres_url` and schema migrations in the Claude apps gateway**

`store.postgres_url` in `gateway.yaml` is the URL the Claude apps gateway uses to reach its PostgreSQL database. The database role behind that URL does more than read and write rows. The gateway applies its own schema migrations, both at boot and on upgrade, so the role must have rights to create tables and to alter tables on the target schema. Grant those two rights when you provision the role for the gateway.